**I've handled software rollouts before, so the SSO side of Claude doesn't worry me. What should our nonprofit put in place on the people side at the very start?**

Anthropic's guidance for Claude for nonprofits admins gives three people-focused tips for Foundation, the opening phase of setup and access. First, identify an implementation leader and have that person complete adoption training. Second, acknowledge challenges early and keep communication open. Third, establish Slack or Teams channels and office hours, with designated ownership so that someone specific is responsible for them. A fourth, more technical tip for the same phase is to bookmark the Claude help center for support.